**Q: New to the Claude Code Migration Kit here. When Round 1 of the stress test finds problems with the rulebook, do the agents fix it? What do I actually get back?**

The agents never edit the rulebook. In `prompts/03-stress-test.md`, each proposed rule change is queued for you with its evidence. Round 1 ends by showing you that amendment queue and the adherence findings, which report whether the pilot's implementer followed the rules. You aren't shown the translations. Both translator workspaces are deleted, the report confirms the deletions, and the workflow exits. Applying amendments is your act at the gate, the human sign-off point. The workflow exits instead of pausing because rule 3 of the kit's CLAUDE.md forbids a workflow that waits mid-run for you. No fan-out starts until you sign off.